Cloud recording, in the Zoom Video SDK for Windows, is the feature that saves session recordings to Zoom's cloud storage. The partner-built Zoom plugin in Anthropic's `knowledge-work-plugins` repository lists three capabilities for it. An application can start and stop recording programmatically, it can handle recording consent, and it can receive notifications about the recording's status.